**Encryption keys section still absent after choosing Organization**

*I already picked Organization from the dropdown at the top of the Data retention page in the Claude Console, as I was told to. I still don't see Encryption keys. I assumed every Console user gets that section, so is this a bug?*

Not every user gets it. With **Organization** selected, a missing **Encryption keys** section has two possible explanations. The first is that your role doesn't include the section. The second is that customer-managed encryption keys (CMEK) aren't turned on for your organization. Look at your role to rule out the first cause. For the second, contact your Anthropic account team, because they are the ones who turn CMEK on.